**What are `/teleport` and `/remote-env` in Claude Code? Someone mentioned them in passing and I have no idea whether they apply to me.**

They are slash commands for working with remote sessions. Claude Code 2.1.0, released January 7, 2026, added the pair so that users could resume and configure remote sessions:

```
/teleport
/remote-env
```

Whether they apply to you depends on your account, since both commands were added for claude.ai subscribers. If you subscribe to claude.ai and want to pick a remote session back up or configure one, these are the commands to try. They need version 2.1.0 or later, which `claude --version` will show.